Eighth graders face a demand in their science writing that sixth and seventh graders do not: competing explanations are introduced, and each student has to address an alternative explanation and rebut it. The two lower grades write their evidence-based explanation in the Claim-Evidence-Reasoning format. This split by grade belongs to the Claim-Evidence-Reasoning Explanation phase of the grades 6–8 structure in the science reference of `k12-lesson-plan-creation`, a skill in the anthropics/k12-teacher-skills repository.